`h323:read:admin`, `h323:write:admin` and `h323:master` are Zoom's classic OAuth scopes for H.323/SIP devices, as listed in the partner-built Zoom plugin for Claude (anthropics/knowledge-work-plugins). `h323:read:admin` views all users' H.323 devices through List all H.323/SIP devices. `h323:write:admin` views and manages all users' H.323 devices, with Create, Update and Delete a H.323/SIP device; the List API is not among its associated APIs. `h323:master` views and manages a sub account's H.323 devices and is associated with all four.